**What's the parameter for listing files by session?**

*I guessed `session_id` for the Files API filter. Also, can I strip the `sesn_` part off the ID before sending it?*

The filter is named `scope_id`, and over REST it is the query parameter `?scope_id=<session_id>`. Leave the ID intact. Pass exactly what `sessions.create()` returned for your Claude Managed Agents session, such as `sesn_011CZx...`, because the API validates the prefix.

In the TypeScript SDK, handing over `session.id` directly avoids any alteration:

```ts
client.beta.files.list({
  scope_id: session.id,
  betas: ["managed-agents-2026-04-01"],
})
```

The `betas` entry is part of the requirement, since filtering by `scope_id` needs the `managed-agents-2026-04-01` beta header.